Persistent memory, their own credentials, and shared context are the three capabilities with which agents can act on work once its structure is in place, according to Anthropic's September 29, 2026 article on Asana's human-agent teams. In Asana's case, that structure means projects and tasks. The article attributes the list of three to the opening post of the same series, "Building effective human agent teams."